Step 0, titled Audit, opens the skill in Anthropic's single-agent-loop-kit (GitHub repository anthropics/single-agent-loop-kit, file `skill/steps/00-audit.md`). The kit is a starter kit for moving a multi-agent system, meaning a router or orchestrator in front of specialist subagents, toward one agent loop. In the audit, Claude is told to find every agent in the system, write down what each one is, and give each a verdict. The instruction is explicit that "Nothing changes in the code during this step."